**How to turn a tool evaluation report into tool fixes**

The Claude Cookbook "Tool evaluation" notebook (Python, published September 10, 2025, model `claude-sonnet-4-6`) produces its report with:

```python
report = run_evaluation(eval_path="evaluation.xml", tools=tools)
print(report)
```

The steps below use its sample run, which tested a `calculator` tool with blank descriptions.

1. **Note the four headline numbers.** The report begins with Accuracy, Average Task Duration, Average Tool Calls per Task and Total Tool Calls.

2. **Sort the failures by cause.** The compound interest task was scored incorrect only on format: the agent replied `$11,614.72` where `11614.72` was expected.

3. **Read the passing tasks too.** The projectile task was right at `87.25`, but it needed 12 calls and 31.06s. Because the calculator lacked the functions, the agent used 0.7071 for both cos(45°) and sin(45°), wrote `**(1/2)` for the square root, and rounded manually.

4. **Find avoidable errors in the agent's Summary.** On the compound interest task, `^` failed as an exponent operator until the agent moved to `**`, as in `10000 * (1 + 0.05/12)**(12*3)`. It later said that `expression` should declare its Python syntax.

5. **Act on the agent's Feedback.** The name "calculator" was praised as clear. The absent tool description and the poorly documented `expression` parameter were criticized, with a call to list the supported operations and functions and to show valid example expressions. Error text drew a separate complaint: it flagged syntax issues but offered no fix, and the agent wanted it to name alternatives for unavailable functions.